**I cloned my team's repo, started Claude Code, and a prompt popped up asking me to approve some servers. I dismissed it without reading, and now I need those tools. How do I get the prompt back?**

Reset your choices for the project and restart. That prompt covers the MCP (Model Context Protocol) servers defined in the repository's `.mcp.json`. From your terminal, in the project, run:

```bash
claude mcp reset-project-choices
```

Restart Claude Code afterward and the approval prompt appears again. Approve the servers this time, then run `/mcp` in the session to confirm that they show as connected.